# Briefing: Amazon Bedrock in the Anthropic Terraform Provider

**Purpose.** Setting `platform = "bedrock"` makes the Anthropic Terraform provider (public beta) manage Claude Managed Agents on Amazon Bedrock. The block requires both `aws_region` and `aws_account_id`.

```terraform
provider "anthropic" {
  platform       = "bedrock"
  aws_region     = "us-east-1"
  aws_account_id = "123456789012"
  workspace_id   = "proj_example"
}
```

**Scope.** Three resource types work here, along with their data sources: `anthropic_beta_bedrock_agent`, `anthropic_beta_bedrock_memory_store`, and `anthropic_beta_bedrock_memory`. Nothing else is available on Bedrock, and these types don't work on other platforms.

**Credentials.** Requests rely on the AWS default credential chain or on the AWS profile named in `aws_profile`. The provider stops when those credentials belong to another account. Unset `AWS_BEARER_TOKEN_BEDROCK` before a run: Claude Managed Agents doesn't accept an Amazon Bedrock API key, so the provider stops whenever that variable is set.

**Project.** On Bedrock, `workspace_id` carries the Amazon Bedrock project ID, which is either `default` or a `proj_...` ID. Because an unset value means `default`, adding or removing `workspace_id = "default"` changes nothing. The provider doesn't check that the project exists.

**Settings that don't apply.** Five arguments aren't available on this platform: `organization_id`, `profile`, `api_key`, `auth_token`, and `base_url`. The environment variables `ANTHROPIC_API_KEY`, `ANTHROPIC_AUTH_TOKEN`, and `ANTHROPIC_BASE_URL` are ignored. `ANTHROPIC_BEDROCK_BASE_URL` is treated differently, since the provider stops if it is set.